**Where's Playground in the Console?**

In the Claude Console, Playground is under the Build section. Anthropic's changelog entry "Workbench is now Playground" includes an image of the Playground page showing templates, with Playground selected under Build. If you are searching for Workbench, note that Playground is its new name. Once there, you can use templates for features like code execution and web search, set any Messages API parameter, and see the full SDK request and API response for each run.